# Troubleshooting: "I used AI on this piece and can't tell whether it is still mine"

**The problem.** A creator brings AI into a project and afterward feels unsure about authorship. Claude Academy's course AI Fluency for Creative Work calls this the authenticity question and phrases it as "if AI touched it, is it still mine?" Helping creators answer it better is one aim of the course's lesson on the Creative Value Lens, a tool that divides the value of creative work into Creative Expression, Human Connection, and Distinctiveness.

**Step one: split authenticity in two.** The lesson describes authenticity as having two parts. One part is the set of decisions in the work itself. The other part is what the audience perceives. A songwriter worried about a lyric can take these separately, first listing the decisions contained in the lyric and then considering how listeners perceive it.

**Step two: look at Connection.** Among the three dimensions, Human Connection is the one that authenticity ties to most directly. Connection means the relationship that the work facilitates. A doubt about authenticity therefore points first to that relationship, and the songwriter can ask what relationship the song supports and whether it has been affected.

**Step three: check the other two dimensions.** Bringing AI into creative work changes the dimensions, and Expression, Connection, and Distinctiveness push and pull on each other. Reviewing Connection alone can miss a shift in one of the others, so the songwriter should go through all three before settling on an answer about the piece.